`metricool-best-time` is a skill in the Metricool Social Media Management plugin for Claude. It gives the best days and hours to post on each of the user's networks, drawing on Metricool. For every network it shows the top three slots in the brand's time zone, and it offers to schedule a post in the top slot.